**The bucket sits in Example Co's cloud, so who links the workspace?**

You do. Picture Example Co, a customer of your organization on Claude Platform, keeping a bucket in its own Amazon S3 or Google Cloud Storage account. Example Co creates the bucket, and it also creates a key if one is used. Registering the bucket beforehand and linking a workspace to Example Co afterward are your tasks. This split is how Enterprise Frontier Safeguards (EFS) handles a bucket that a customer holds.